**What to have ready before declaring an MCP server**

To connect a remote Model Context Protocol (MCP) server while creating an agent in Claude Managed Agents (beta), a developer needs the server's endpoint and a unique label for it, but no token yet. The endpoint goes in `url`, the label goes in `name`, and `type` is fixed at `"url"`. None of the three can be omitted. Together they form one entry of the `mcp_servers` array:

```json
{
  "type": "url",
  "name": "github",
  "url": "https://api.githubcopilot.com/mcp/"
}
```

On Amazon Bedrock the setup differs, because AgentCore Gateways take over from server URLs.